**Seeing what particular users did**

To pull only the activities of specific people from Claude's Compliance API feed, first look up their `user_...` IDs through `GET /v1/compliance/organizations/{org_uuid}/users`, then send those IDs to `GET /v1/compliance/activities`. User IDs are the only kind of actor ID this filter currently supports. Two parameter names do the job: `actor_ids[]` and its alias `user_ids[]`, added for consistency with the other compliance routes. If you supply values under both names, the endpoint combines them into one list.

```
GET /v1/compliance/activities?user_ids[]=user_...
```